Lena leaves a long refactor running unattended in Claude Code while she works elsewhere. Partway through, she sends it `/install-github-app` without opening the session, expecting a setup dialog, and gets a text reply instead.

Her refactor is in a background session, which has no interactive terminal of its own. A command that opens an interactive dialog can't show one while no terminal is attached. Three things respond with a message in that state: `/install-github-app`, the `/mcp` settings list, and the authentication actions in the MCP server menu.

The commands aren't disabled for the session. Lena attaches to it from agent view and runs `/install-github-app` again, and with a terminal attached it works normally. The exception is v2.1.208 through v2.1.212, which refused these commands even with a terminal attached. On those versions she would use a regular `claude` session or upgrade.